**Q: If a Claude API stream fails partway through, I figured the SDK would raise the same status-specific error class that a failed non-streaming call gets. Does it?**

A: It does not. According to the Claude SDKs' shared rules in the anthropic-sdk-rust CLAUDE.md, an `error` event in a stream arrives after a 200 response. For that reason it never gets the error class for an HTTP status or for an error code. Code that has to distinguish one mid-stream failure from another does so by the `error.type` in the event.